**`sandbox.ignoreViolations` in Claude Code**

`sandbox.ignoreViolations` is a Claude Code setting that silences sandbox violation reports, the reports produced when the sandbox refuses a command's access. It is intended for paths that you expect a command to probe and be refused, for example a tool that checks `/etc/hosts` on startup. Matching denials no longer show up as violations or in what Claude sees. The setting grants no access: the sandbox still blocks the attempt, and only the report is suppressed.